**Batch API, Files API, Skills API, Code Execution and Web Fetch on a HIPAA-ready Claude API organization**

The Batch API, the Files API (beta), the Skills API (beta), Code Execution and Web Fetch are five Claude Platform features that fall outside Anthropic's Business Associate Agreement (BAA). On a HIPAA-ready API organization the restriction goes further than a lack of coverage: these five features are not accessible to HIPAA-ready API users at all. External MCP is treated differently, because it remains usable on such an organization even though the data it sends to third parties is uncovered.